Notion preloaded Claude's publicly available skills into the Claude agents it offers through External Agents, its feature built on Claude Managed Agents. The preloaded set covers making PowerPoints, PDFs and docs. Product manager Eric Liu told Anthropic the reason was that "Claude has a lot of great skills." In his description, a skill concerns how an agent does a piece of work.